**A prover that answered `unsupported` to everything**

Every proposal for more network access would fall to a person if the prover could decide none of them, and NVIDIA OpenShell 0.1.2 has a quirk with that effect. Rules arriving from its gateway include `port` as well as `ports`, the prover finds no unambiguous port, and each candidate policy comes back `unsupported`. The workaround in claude-quickstarts' openshell-policy reference is to write only one of the forms and to reject any rule where the fields conflict, which is done by `agentpolicy`.